**Asking STS from Python for a 300-second, RS256-signed token**

A Python workload with AWS credentials can request an identity token addressed to the Claude API, signed with RS256 and lasting 300 seconds, to use in Workload Identity Federation. The audience goes in square brackets, since the parameter is a list, and the STS client names a region:

```python
import boto3

jwt = boto3.client("sts", region_name="us-east-1").get_web_identity_token(
    Audience=["https://api.anthropic.com"],
    SigningAlgorithm="RS256",
    DurationSeconds=300,
)["WebIdentityToken"]
```

The `boto3` method is `get_web_identity_token`, and the token is read from the key `WebIdentityToken`.